**We'd like to try claude-fable-5 or claude-mythos-5 from our C# app. What is the earliest Anthropic.Bedrock version that knows about them?**

That would be 0.9.0. The Anthropic C# SDK's Anthropic.Bedrock package added support for the models claude-mythos-5 and claude-fable-5 in version 0.9.0, released on 2026-06-09. The addition came with support for server-side fallbacks on refusal, meaning fallbacks that are handled on the server when a request is refused. Not every API provider supports server-side fallbacks, and for those that do not, the same release supplied a client-side fallbacks middleware. Version 0.10.0 shares the date 2026-06-09, so go by the version number when you check your project.